Everything at a trading-card auction site runs in Rust, including a small operations binary. Its maintainer planned to hand-roll HTTP calls to see who belongs to the company's Anthropic organization, figuring the SDK only handled messages.

The Rust SDK for Claude Platform covers this through the Admin API, which manages the organization rather than sending messages and is present in releases from August 26, 2026 on. It needs the crate's `admin` feature:

```
cargo add anthropic --features admin
```

Accessors are methods, each called with parentheses, and parameters come from a params type:

```rust
client.beta().organization().users().list(UserListParams::new().limit(10))
```

Following that call with `.await` returns one page, while `.auto_pager()` walks all of them. The client reads an Admin API key from `ANTHROPIC_API_KEY` automatically.